`zoom-meeting-sdk-web-component-view` is the skill that the partner-built Zoom plugin for Claude uses for building a custom web UI around a real Zoom meeting. The plugin's cross-product routing skill, `zoom-general`, names it as the correct path for that intent and lists `zoom-video-sdk` as the route to avoid. `zoom-general` also gives a wording rule: if a prompt says "meeting" plus custom UI, video, layout or embed, it prefers `zoom-meeting-sdk-web-component-view`. The plugin lives in the `anthropics/knowledge-work-plugins` repository.